**Q: Migrating a coding agent from Claude Sonnet 4 to Claude Sonnet 5.6. Some exact-match checks on tool input strings now fail, though the text looks identical. Ideas?**

Look at the end of the strings. Coming from Claude Sonnet 4, string values in tool input keep their trailing newlines on Claude Sonnet 5.6, so `"done\n"` won't equal `"done"`. Review any code that needs an exact match.

Escaping is the other suspect. On Claude Sonnet 5.6, tool call arguments can be escaped differently than on Claude Sonnet 4, Claude Sonnet 4.5 or Claude Haiku 4.5. Read the arguments with a standard JSON parser instead of comparing the raw text.